Retention, redaction and deletion of session data fall to the developer running a self-hosted Claude Managed Agents worker (beta). Conversation content and tool outputs travel through the worker and remain in the developer's environment, and after delivery Anthropic has no visibility into what the worker does with them. Whatever your own policies say about keeping or removing that data, your systems have to carry it out.